Screenwriters upload drafts to a Claude-powered tool that returns notes on structure and character. The developer wants to know whether the notes show real insight, but each checklist she drafts for a model grader misses what the company's story editor notices at once.

When even a rubric is hard to write, the fitting eval method is the human spot-check. A comparable question is whether a legal brief demonstrates sound reasoning. For outputs like these, a handful of human-graded examples may be worth more than a hundred model-graded ones.

In practice she curates a small subset of the eval's cases, runs the app on them, and has the story editor grade the notes by hand. The tradeoff should be stated openly to the team: because a person does the grading, the method limits how often the eval can run.